In Claude Managed Agents (beta), the vault is the per-user unit of authentication: it groups the credentials that belong to a single end user. A developer passes the vault reference as a parameter on each session. Because of that placement, the `agent` resource can stand for the product as a whole, while each `session` resource carries the identity of the particular user being served. One agent can therefore run Alice's session with Alice's vault and another user's session with that user's vault.